`anthropic-java` and `anthropic-java-google-cloud` are the two artifacts, both in group `com.anthropic` at version `3.27.0`, that give a Java project `GoogleCloudBackend`. That is Java's form of the beta SDK client for Claude Models on Google Cloud (Anthropic managed). In Gradle, declare them like this:

```kotlin
implementation("com.anthropic:anthropic-java:3.27.0")
implementation("com.anthropic:anthropic-java-google-cloud:3.27.0")
```

A Maven build lists the same group, artifact IDs and version as two `<dependency>` entries.